Adding a thinking budget to an agent loop built on the Claude Messages API calls for two checks. First, any request that forces a tool call will fail with an error while the budget is set. Second, reasoning between one tool call and another requires a beta. Both limits come from extended thinking, the deprecated `budget_tokens` mode used with earlier models such as Claude Haiku 4.5.